An install's CA fingerprint is what shows whether a Claude Enterprise MCP tunnel install is on the certificate authority (CA) that setup added. You print the fingerprint, and an Owner (Owner or Primary Owner) compares it with that CA, which is listed under **Certificates** on the tunnel's page in claude.ai. If the two don't match, revoke nothing and replace the CA that setup created. A match lets you move toward the tool call test. For research preview tunnels, this applies on release 3.0.0 or later only.